Plugin commands are Claude Code slash commands that come bundled with a plugin. Their location is `plugin-name/commands/`, where `plugin-name` stands for the plugin's own name, and they are available when that plugin is installed. The `/help` listing labels them "(plugin-name)". As the command-development skill in Anthropic's plugin-dev plugin describes them, their use is plugin-specific functionality.